A new engineer has cloned Anthropic's example code for a hosted shopping agent. He wants the piece that answers the agent's store requests running on his laptop, and he needs to know what address it uses and what he can configure.

That piece is storefront-mcp-server in the anthropics/commerce-agents repository, the MCP server that a shopping agent on Managed Agents calls. One command starts it:

```bash
python shopping-agent/managed-agents/storefront-mcp-server/storefront_mcp_server.py   # 127.0.0.1:8200/mcp
```

It listens at `127.0.0.1:8200/mcp` and serves the retail example's mock storefront by default. It reads the environment variables `STOREFRONT_MCP_HOST`, `STOREFRONT_MCP_PORT`, `STOREFRONT_MCP_USER_ID`, `STOREFRONT_MCP_SESSION_ID` and `STOREFRONT_MCP_MEMORY_FILE`. `STOREFRONT_MCP_USER_ID` names the one customer that the reference server acts for. If he changes the host, he should know that the server refuses anything other than loopback unless `STOREFRONT_MCP_UNSAFE_ALLOW_NO_AUTH=1` is set, which states that an authenticating gateway is in front of it.